Time-to-feedback dropped by an average of 75%, and by as much as 97%, when only new or impacted tests were run, the CircleCI case study reports. It likewise gives a 75% reduction in average test run time for customers who use the feature. The technique behind these numbers is predictive test selection, which CircleCI calls Smarter Testing.